**True or false: operating an MCP tunnel with programmatic access**

These statements concern MCP tunnels on Claude Platform (research preview) deployed with the Anthropic Helm chart. With programmatic access, the chart's setup component authenticates to the Tunnels API through Workload Identity Federation and stores the tunnel token and certificate authority (CA) in a Secret.

**1. Raising `tunnel.tokenVersion` and running a plain `helm upgrade` rotates the token.**
False. The setup component re-runs on an upgrade only when forced, so the command also needs `--set setup.force=true`.

**2. An API token must be revoked as part of that rotation.**
False. Authentication is federated, so no API token exists to revoke.

**3. Automatic certificate renewal calls Anthropic's API.**
False. The job signs the new server certificate locally with the CA that is already in the Secret. The Kubernetes RBAC granted by the chart is all it needs.

**4. Once the renewal CronJob exists, nobody needs to watch expiry.**
False. The chart supplies automation, but monitoring expiry and confirming that renewal completed stay with you. Installs without programmatic access have no CronJob at all, and their certificates are signed by hand.

**5. A federation rule written for chart 1.x should be changed when moving to chart 2.0.0.**
True. Change its scope in the Claude Console from `org:manage_tunnels` to `workspace:manage_tunnels`.

**6. Programmatic access fits stricter availability requirements better than manual rotation.**
True. The chart rotates the token atomically. In manual mode, **Rotate token** on the tunnel's Console detail page invalidates the current token at once, and a pod that restarts with it (eviction, node drain, OOM) cannot reconnect until the `mcp-tunnel-token` Secret is updated and the rollout finishes.